The director of a community food pantry has a long funding announcement open and does not know which details to pull out. The drafting reference of the grant-rfp-writer skill, part of Anthropic's Small Business plugin, answers with a compliance matrix, which it defines as the checklist the submission is validated against. It says to extract these items from the solicitation:

- Every required section, in the order the solicitation names them
- Page limits, per section and overall
- Format constraints: font, size, margins, line spacing, file type, file size
- Every required form, certification, and attachment
- Evaluation criteria with their point values
- Question deadline, submission deadline with time zone, submission method

The director builds this before writing any prose, because the reference warns that a technically excellent response missing a required form scores zero.